A sailing club volunteer, Tomas, has a Rust function that takes two coordinates and returns a forecast. He is unsure how to tell an AI application what the function does, what it accepts and what it hands back.

Turning it into a Model Context Protocol (MCP) tool, a function the LLM can call with user approval, answers all three questions. The MCP Rust weather server tutorial (revision 2026-07-28, `rmcp` crate) puts the description and output schema in the `#[tool]` attribute, takes input through `Parameters<...>`, and returns `Result<CallToolResult, ErrorData>`:

```rust
#[tool(
    description = "Get weather forecast for a location.",
    output_schema = schema_for_output::<Forecast>()
)]
async fn get_forecast(
    &self,
    Parameters(MCPForecastRequest { latitude, longitude }): Parameters<MCPForecastRequest>,
) -> Result<CallToolResult, ErrorData> {
    // ...
}
```

`MCPForecastRequest` is a struct of two `f32` fields deriving `serde::Deserialize` and `JsonSchema`. `Forecast` derives `Serialize` and `JsonSchema`, which lets the server advertise its shape as the output schema.